**Can colleagues share a login on Claude Enterprise?**

Sharing login credentials is not allowed, and neither is letting a colleague work from your account. A user who has reached their own spend limit or usage limit can't switch to another user's account to get around it. These restrictions follow from how Claude Enterprise seats are assigned: each goes to a single named person, who alone may sign in. The same holds for the legacy Chat, Chat + Claude Code, Standard and Premium seat types.